Kris Efland, Deepgram's VP of Engineering, explained in Anthropic's case study what set Claude apart for the speech-model company. "The differentiator is the ecosystem with Claude Code, Cowork, MCP, skills, and subagents," Efland said. MCP stands for the Model Context Protocol, over which Deepgram connects Claude Code to systems such as Slack and GitHub, and skills at Deepgram are reusable solutions saved as SKILL.md files.